**Q: I'm new to this and trimming components from the SRE agent in agent-sdk-workshop to see what matters. What do I lose if I take out the knowledge one?**

Removing the `knowledge` component from the SRE agent breakout leaves the agent unable to check past post-mortems, the write-ups of earlier incidents. Those post-mortems are part of the breakout's mock data and exist so that the agent can see whether a problem has happened before. The workshop suggests this removal as an experiment: watch whether the agent then misses the pattern from the mock Feb 14 incident. Asking "Has something like this happened before?" with `knowledge` present and again with it removed gives two answers to compare.